**Can I approve Claude Code's tool requests from my phone? Any catch?**

You can with the `--channels` permission relay, added in Claude Code 2.1.81. The `--channels` flag itself arrived in 2.1.80 as a research preview that allows MCP servers to push messages into your session. With the relay, a channel server can forward tool approval prompts to your phone, provided that the server declares the permission capability.

The catch came in version 2.1.83, which disabled the `AskUserQuestion` tool and the plan-mode tools when `--channels` is active. From that release, those tools were turned off in any session running with the flag.